A freshly opened AWS account at a plumbing-dispatch company has an empty role waiting for the job-summary agents. The developer has pointed a self-hosted Claude Managed Agents server at Amazon Bedrock and has to say what the account needs before a model can be called.

There are two requirements for invoking models. First, each model that the agents use has to be enabled in the AWS account. Second, the identity that the server signs its calls with needs both of these actions:

- `bedrock:InvokeModel`
- `bedrock:InvokeModelWithResponseStream`

Grant them on the models and also on the inference profiles in use. The profiles matter because the server, by default, adds `us.anthropic.` to the front of each model ID, and the result names a cross-region inference profile. Reading Amazon Bedrock's model lists needs separate permissions, unless `inference.list_models` is `false`.